# Questions about directing Claude Code as an agent

**What makes Claude Code different from chat in Claude?**
The models underneath are the same, and the tools differ in shape. Chat in Claude, on the web, in Claude Desktop or on mobile, suits conversations and one-off questions. Claude Code acts on a repository: it reads the code, edits files and runs commands. You reach it through the "Code" tab in Claude Desktop, in a terminal, or through the VS Code and JetBrains extensions (IntelliJ, PyCharm and others), which offer the same features inside the editor.

**How do I give it standing instructions?**
Write them in `CLAUDE.md`, the project file that sessions load automatically. Good entries are rules that tooling can't enforce and that a newcomer would get wrong on the first day, such as "deploy from release, not main" or "all IDs are strings". Stay under two screens.

**What if those instructions are ignored?**
Check for two faults. A file that is too long or too vague should be trimmed to the rules that matter. Rules buried in prose should move near the top and take an imperative form: "Never X. Always Y."

**How do I correct it while it is working?**
Press Ctrl+C. The current generation is cancelled and the conversation stays, so you can say what to do instead.

**Can one task be split into parallel parts?**
Yes, that is what subagents are good for. They can search different areas of the codebase at once, review a diff along separate dimensions, or generate competing implementations. The main session then aggregates what they return.